The discover-brand skill in Tribe AI's Brand Voice plugin for Claude Cowork gives Claude three rules for avoiding duplicates. Claude is told to track source URLs so that the same document is detected across platforms, and to prefer the most recently updated version when content appears on several platforms. It should also note when Notion federation, which returns results from connected platforms, surfaces content from elsewhere, so that double-searching is avoided.